During a review of admin settings, Nkechi Ramirez asks who decides which Slack channels get to run Claude on the firm's own runners. The answer is broader than the admin list.

A Claude Tag channel rule assigns a self-hosted environment by channel name. Anyone able to create or rename a channel can give it a name that fits the pattern, and Claude's new sessions in that channel can then start on those runners. Nkechi should therefore pick an environment that any channel the rule covers could use safely. For a rule that applies to all workspaces, that means channels in every connected workspace.

Isolation is the second precaution. Each session should get its own fresh container or VM, so that sessions from one channel can't read another channel's transcripts and memory.